At a fitness-coaching startup, the server chart already has the outbound proxy enabled, and the engineer now has to tell the agents' sandboxes where it is. This is the sandboxes' side of the egress gateway for self-hosted Claude Managed Agents on Kubernetes, configured in `cma-values.yaml`.

She first runs `kubectl -n cma-server get svc`, which lists two Services. A new install names them `cma-server` and `cma-server-egress`. She sets `egress.mode` to `gateway` and adds a `gateway` block:

```yaml
egress:
  mode: gateway
  gateway:
    serviceIP: 34.118.224.53   # the address that you chose
    serverService: cma-server
    serverEgressService: cma-server-egress
    apiServerCIDRs:
      - 203.0.113.10/32        # the cluster's API endpoint
```

`serviceIP` is the free address in the cluster's Service range that she picked for the gateway. `serverService` and `serverEgressService` take whatever names her command printed. She leaves the file's other `egress` values in place.